A customer support assistant at a travel company should get refund functions only after a booking has been identified. Mei's current workaround ends the conversation and starts a new one with a different list of functions, copying the history across. The assistant is built on the Anthropic TypeScript SDK.

Two SDK releases concern changing tools partway through. Version 0.115.0, released on 2026-07-24, added tool addition blocks, tool removal blocks and `tool_change` events. Version 0.116.0, released on 2026-08-07, then added the beta named `mid-conversation-tool-changes-2026-07-01`.

To have the blocks, the events and the beta value in the SDK together, Mei needs version 0.116.0 or later. She should plan with the status in mind: `mid-conversation-tool-changes-2026-07-01` was added as a beta.